**Comparison: whiteboard, content and collaborator tools in Zoom Whiteboard for Claude**

Once a whiteboard exists in Zoom, the Zoom Whiteboard for Claude plugin can act on three different targets: the whiteboard itself, its content and its collaborators. Four tools manage existing whiteboards, three work with content and four manage collaborators. Comparing them by action shows where the groups line up and where they differ.

**Retrieving.** Each target has a tool with "get" in its name: `get_a_whiteboard` for the whiteboard, `whiteboard_content_get` for content and `get_collaborators_of_a_whiteboard` for collaborators. The whiteboard group also has `list_whiteboards`, the only tool in the plugin whose name uses "list".

**Changing.** The verbs differ here. For the whiteboard, the tool is `update_a_whiteboard_metadata`, and its name refers to the whiteboard's metadata. Content uses "save" in place of "update", in `whiteboard_content_save`. Collaborators have two tools, `add_collaborators_for_a_whiteboard` and `update_a_whiteboard_collaborator`.

**Deleting.** All three targets have a separate delete tool. The name of each identifies what it removes: `delete_a_whiteboard` names the whiteboard, `whiteboard_content_delete` names content and `delete_a_whiteboard_collaborator` names a collaborator.

Read by target, the whiteboard group offers list, get, update metadata and delete. The content group offers get, save and delete. The collaborator group offers add, get, update and delete.